**A bundle from a stranger's repository**

Renée administers developer laptops at a logistics firm. An engineer asks to install a Claude Code add-on found online and argues that it does nothing unless he calls it.

His assumption is wrong for Claude Code plugins. If the plugin defines MCP servers, which are tool servers that Claude Code connects to, they run alongside every session in which the plugin is enabled. Its hooks, commands tied to lifecycle points such as after every edit, fire whenever their events occur. All of this runs as the engineer himself, with his permissions. Renée should therefore have the plugin reviewed for security and trust before it is installed, including which servers it defines and which commands its hooks run.